**Q: Got a 409 creating a federation rule on the Claude API. Why? Also, can I name it "Prod Deploy"?**

A duplicate `name` returns 409, so check whether your organization already has a rule with that name. The field must be unique within the organization, not merely within a workspace.

"Prod Deploy" doesn't fit the format. On the beta endpoint `POST /v1/organizations/federation_rules`, `name` is a slug identifier made of lowercase letters, digits and hyphens, between 1 and 255 characters long. Capitals and spaces fall outside that set. A valid version looks like this:

```json
"name": "prod-deploy-pipeline"
```

Free-form wording belongs in the optional `description` field, which holds up to 2000 characters.